The shared personal-data file in Anthropic's small-business plugin (`small-business/shared/personal-data.md`) says that dates of birth are never reproduced in any output. It says the same of the home addresses of employees and contractors. The file draws a line between where a person lives and where a person works: the home address stays out, while "a work location is fine."